**Measuring whether a Claude Code plugin actually steers Claude**

Loading without errors does not prove that a Claude Code plugin works, because it can still fail to steer Claude the way its author intends. To measure how dependably the plugin shapes what Claude does, the author first writes eval cases, which are test cases for the plugin. Those cases are then run once the plugin is ready to test, with the plugin and without it, and the gap is scored. The shell command that does this is `claude plugin eval`.